**I'd like to log something useful after each Managed Agents create call in my Go program. Which fields can I read off the results?**

With Anthropic's Go SDK, the agent that `client.Beta.Agents.New` returns exposes `agent.ID` and `agent.Version`. The session that `client.Beta.Sessions.New` returns exposes `session.ID` and `session.Status`.

```go
fmt.Printf("Agent ID: %s, version: %d\n", agent.ID, agent.Version)
fmt.Printf("Session ID: %s, status: %s\n", session.ID, session.Status)
```

The agent fields matter beyond logging in Claude Managed Agents. Store `agent.ID`, since agents are persistent and later sessions reference them by ID. `agent.Version` is the value to pass, wrapped as `anthropic.Int(agent.Version)`, when a session should use that specific version of the agent.